# Design note: chunking and search for a RAG system

**Goal.** Users will ask Claude specific questions about a collection of financial reports. The design uses Retrieval Augmented Generation (RAG), in which documents are split into smaller pieces (chunks) and each prompt carries only the relevant ones. RAG fits this goal because it handles very large documents, scales to multiple documents, and operates over collections as well as single files. It also lets Claude attend to just the most relevant content.

**Components to build.** RAG introduces two pieces of work that the team owns:

- A preprocessing step turns each report into chunks.
- A search mechanism locates the chunks that are relevant to a given question.

**Open decision: how to chunk.** Text can be divided in many ways, and the candidates include these:

- Chunking by equal portions cuts the text into pieces of the same size.
- Chunking by headers and sections follows the document's own structure, such as Executive Summary, Risk Factors and Future Outlook.
- Chunking by semantic meaning divides the text according to what it is about.

Other strategies exist as well. Every approach has tradeoffs, so the team will evaluate the candidates against this specific use case before choosing one.

**Known risk.** The chunks that search returns might lack some of the context Claude needs to answer a question. The evaluation should therefore check, for sample questions, whether the retrieved chunks hold all the necessary information.